A warehouse operations assistant on the Claude API halts the whole chat when its attempt to condense old turns comes back empty. Shift managers see an error even though the conversation is intact.

The app uses on-demand compaction (beta `compact-2026-09-04`), where `"compaction": {"type": "summarize"}` asks for a signed `compaction` block containing a summary. A response without the block is a 200 with empty `content`, and the app has two ways forward: resend, adjusted as `stop_reason` suggests, or continue without a summary.

A `max_tokens` stop means that the summary was cut off, so the resend gives it more room, with `max_tokens` at 16,000 or more. A `model_context_window_exceeded` stop means that the summarization prompt did not fit, so the resend carries fewer messages, still exactly those of a request already sent. The assistant can also skip the retry and keep answering managers against the full history.